Halfway through building a tool that adds meetings to Zoom IQ and then shows the results, a freelance engineer wonders whether she must request a separate viewing permission on top of the one that lets her make changes.

The Zoom plugin's `classic-scopes.md` reference, in the anthropics/knowledge-work-plugins repository, shows that the write scopes already carry read APIs. A classic OAuth scope is a named permission with a list of associated APIs, and the lists for `iq_conversation:write` and `iq_conversation:write:admin` include five that only read data:

- List conversations
- Get conversation information
- Get conversation interactions
- Get conversation content analysis
- List scheduled meetings

These sit beside the APIs for adding, uploading, reassigning and deleting conversations. After adding a conversation by meeting UUID, her tool can call Get conversation content analysis, which is listed under the same scope.